Every Friday, Tomás, a product designer, clears his mailbox down to nothing. This week the legal team told him to keep material tied to a dispute, and he can't tell whether a few old threads are related.

The default hold notice template in the legal-hold skill, part of Anthropic's claude-for-legal litigation-legal plugin, addresses both points. A hold notice tells custodians, the employees likely to have relevant material, to preserve it. Its "DO NOT" list reads:

```
- Delete, modify, destroy, or dispose of any potentially responsive material
- Auto-delete or "Inbox Zero" any email or messaging
```

His Friday cleanup therefore stops while the hold applies. For the uncertain threads, the template says: "IF YOU ARE UNSURE whether something is covered, ERR ON THE SIDE OF PRESERVING." He keeps them, and he can direct questions to the legal contact named in the notice.